**Q: My understanding is that the August 2026 Claude Tag update sped up the first reply but not the actual work. Is that correct?**

That's correct. After the August 13, 2026 update, Claude Tag (Claude added to a Slack channel) acknowledges you in seconds, where it used to operate silently while starting up. Anthropic credited the additional context Claude holds for the quicker response. It was also explicit about the limit of the change: the work itself takes as long as it always did. What went away is the silent first minute, when you couldn't tell whether Claude had heard you.